**A 429 with request budget to spare**

Status 429 usually means a Claude Compliance API request budget ran out, with one exception tied to session size. When a local session (one that runs on a user's machine) is very large, fetching its messages might produce a 429 that has nothing to do with the 600-requests-per-minute limit or with any limit placed on your organization. The local session messages endpoint is its only origin, and the error is called "Server busy reading large transcripts".